Go SDK releases before 1.68.0 and Java SDK releases before 2.59.0 are examples of Claude SDK versions typed to the `skills-2025-10-02` response shapes of the Skills API. From those version numbers on, the beta Skills namespace (`client.Beta.Skills` in Go, `client.beta().skills()` in Java) returns the non-beta shapes. Code that depends on the types for the beta shapes should stay on an earlier release until it has been migrated.